**Worked example: Monday client prep in Claude Cowork**

Anthropic illustrated its July 7, 2026 update to Claude Cowork, the product in which users hand Claude a task to complete, with a scheduled piece of client preparation. The example is illustrative and shows how the changes in that update fit together.

**Setting it up.** A user schedules Monday's client prep for 6 am and closes the laptop. Cowork work continues in the background, and scheduled tasks run with no device online.

**The run.** At 6 am, Claude works through the email threads, the transcripts and recent news. It builds the briefing doc. It also drafts the follow-up email and leaves it unsent.

**Picking it up.** The user reviews the results over coffee. With Cowork on mobile and web, work follows the user across devices: a task can be started at a desk, checked from a phone and collected as finished output anywhere.

**If a judgment call comes up.** Anthropic says that when Claude reaches a decision only the user can make, it asks, and the question reaches the user's phone. The user can redirect a draft in the middle of a meeting while Claude keeps going. According to Anthropic, nothing ships until the user has reviewed and approved it.